# Test plan: file tools that Claude calls from code

This plan covers the handlers for `get_file_info`, `read_full_file` and `read_file_summary` in an application that uses programmatic tool calling on the Claude API. With that feature, Claude writes code in the code execution container (tool version `code_execution_20260120` or later) and the code requests the tools. A script of the kind under test, in Python:

```python
path = "/tmp/example.txt"
file_info = json.loads(await get_file_info({"path": path}))
if file_info["size"] < 10000:
    content = await read_full_file({"path": path})
else:
    content = await read_file_summary({"path": path})
print(content)
```

| Case | Condition | Expected result |
| --- | --- | --- |
| Small file | `get_file_info` returns `{"size": 2000}` as a JSON string | The script's next request is `read_full_file` |
| Boundary | The size is exactly 10000 | The script takes the `else` branch and requests `read_file_summary` |
| Caller detection | A `tool_use` block arrives with `id`, `name`, `input` and `caller` | The handler treats `caller.type` `code_execution_20260120` as programmatic and logs `caller.tool_id`, the ID of the `server_tool_use` code execution call |
| Handler failure | The file cannot be read | The handler returns an error message as the `content` of the `tool_result`, which the running code receives and can act on |
| Slow storage | A read hangs | The handler's own timeout fires well inside the window of about 4 minutes that a pending call allows |
| Long summary job | Summarizing approaches that window | The work is divided into smaller chunks |

The first two cases matter because the choice of the second tool depends on the first tool's result. The last two cases check the recommended defenses against the programmatic call timeout: a time limit on tool execution and shorter operations.